**Q: Could someone show me a minimal Claude API tool where one argument is mandatory and another is optional but limited to a couple of values?**

Here is a user-defined weather tool in JSON, ready for the request's `tools` parameter:

```json
{
  "name": "get_weather",
  "description": "Get the current weather in a given location",
  "input_schema": {
    "type": "object",
    "properties": {
      "location": {
        "type": "string",
        "description": "The city and state, e.g. San Francisco, CA"
      },
      "unit": {
        "type": "string",
        "enum": ["celsius", "fahrenheit"],
        "description": "The unit of temperature, either 'celsius' or 'fahrenheit'"
      }
    },
    "required": ["location"]
  }
}
```

The `input_schema` is JSON Schema. Listing `location` in `required` makes that string mandatory. Since `unit` is absent from the list, it is optional, and its `enum` restricts the value to `celsius` or `fahrenheit`.